**Using the `[1m]` suffix**

The `[1m]` suffix selects a model's 1 million token context variant by name in Claude Code. Append it to a full model name or to a model alias. On an alias, the suffix applies to whichever model the alias resolves to, and `opus[1m]` has no effect when `opus` already resolves to Opus 4.7 or later. Access for Opus 4.6 and Sonnet 4.6 depends on the plan.

```text
/model claude-opus-4-6[1m]
/model claude-sonnet-4-6[1m]
/model opus[1m]
```